`inferenceAnthropicApiKey` and `inferenceCustomHeaders` are MDM (mobile device management) keys that Claude Desktop v1.8089.0 (2026-05-19) added. `inferenceAnthropicApiKey` is a string holding the Claude API key, with the JSON path `inference.credential.apiKey`. `inferenceCustomHeaders` is an object holding custom inference headers, with the JSON path `inference.customHeaders`. That second key was a rename, and its earlier name was `inferenceGatewayHeaders`.

```json
{
  "inference": {
    "credential": {
      "apiKey": "<string>"
    },
    "customHeaders": "<object>"
  }
}
```